A marathon training app's coach agent localizes searches to the runner's area and caps how much of each fetched page it keeps. Its research helper needs longer excerpts from articles. The developer worries that the stricter cap will win, as happens with site lists.

It will not. In multiagent sessions of Claude Managed Agents (beta, header `managed-agents-2026-04-01`), `max_content_tokens` (the `web_fetch` content cap) and `user_location` (which localizes `web_search` results) are not combined across agents. A thread takes the first value found in this order:

1. its own tool configuration
2. the agent that called it
3. the current configuration of the session's agent

The helper can set its own `max_content_tokens`, a positive integer, and that number is used. By leaving `user_location` unset, it picks up the value from the coach that called it.